**Long-time Terraform user. With Anthropic's provider, does destroy mean the same thing for every resource type?**

It doesn't; the effect depends on the type. Two cases in the beta provider deserve attention before you approve a plan:

- Destroying an `anthropic_skill` deletes every version of the skill, including earlier ones.
- Destroying an `anthropic_workspace` archives the workspace for good and ends its API keys, so anything authenticating with those keys loses them.

For other types, such as agents, vaults or memory stores, read the deletion-protection page of the Terraform provider docs and the resource's Terraform Registry page before assuming either behavior. `deletion_protection` is on by default and blocks destroying a protected resource, but not every type has it.